**Path error at startup after another session updated a synced plugin**

On Claude Code versions before v2.1.299, one session could update a plugin synced from claude.ai and move its files just before a second session on that machine started. The second session could then show `commands path not found` at startup. A restart of Claude Code gets the plugin loaded, and v2.1.299 or later removes this cause of the message. You can recognize the case by the row's label, a tag like `synced[0]`.